**Disable API Key (Anthropic beta Organization API)**

Disable API Key is an endpoint of Anthropic's beta Organization API that turns an API key off until it is enabled again. The key is identified by its ID in the path:

```
POST /v1/organizations/api_keys/{api_key_id}/disable
```

The change is reversible. A disabled key is turned back on by a companion endpoint, Enable API Key, which takes the same ID:

```
POST /v1/organizations/api_keys/{api_key_id}/enable
```